**Capping what an overnight job can spend**

A small team runs an agent overnight to migrate a legacy codebase. To avoid a shocking bill, they wrote a script that checks spending every minute and halts the agent when the number looks too high. Spending can pass the limit between checks.

Claude Managed Agents has this control built in: create the session with a budget. Before every model request, the platform checks whether the consumed list cost has reached the cap, and it pauses the thread if so. Because the gate runs ahead of each model request, a budget is the recommended way to enforce a spend limit, in place of polling usage and interrupting.

Reaching the cap does not terminate the session. It goes idle with `stop_reason: budget_reached`, and the team can continue the migration later by raising or removing the budget.